Code sessions in Claude Desktop on Claude for Government use Claude Code built into the desktop application. They run on the user's workstation itself rather than in the local virtual machine that Claude Desktop uses for code and shell commands in Chat and Cowork. Any shell command Claude runs during a Code session executes on the workstation's own operating system, and it runs under the user's own account.